The Anthropic PHP, Ruby and Rust SDKs support Claude Models on Google Cloud (Google managed) after the installs below. PHP pairs `anthropic-ai/sdk` with `google/auth`, Ruby pairs `anthropic` with `googleauth`, and Rust enables the `vertex` feature of `anthropic` and adds `tokio`.

```bash
# PHP
composer require anthropic-ai/sdk google/auth

# Ruby
bundle add anthropic
bundle add googleauth

# Rust
cargo add anthropic --features vertex
cargo add tokio --features macros,rt-multi-thread
```